**How do I refresh a linked cloud account, and does it work for AWS, Google Cloud and Azure alike?**

Go to the **Linked accounts** page in Anthropic's Verification Portal, open the account, and click **Refresh**. A refresh verifies the account again and links its new Claude Platform organization to yours.

The button isn't on every account. It appears only for an AWS account or Google Cloud project that you linked with the standard "Link a cloud account" steps. An Azure subscription doesn't have it, and neither does an account that was linked some other way. You can't undo the link that a refresh creates, so check for reasons to wait before you click.